The founder of a fan-fiction community plans to use Claude Haiku 5.5 (`claude-haiku-5-5`) to suggest story tags. Before committing, she wants to know how the model was tested for safety. Her approach so far has been typing a dozen tricky prompts herself and noting the replies in a spreadsheet.

Anthropic publishes a document for this question: the Claude Haiku 5.5 system card. It covers the safety evaluations of the model and the decisions made about its deployment, and it is available here:

https://www.anthropic.com/document/claude-haiku-5-5-system-card

The system card is easy to confuse with the similarly named system prompt. The prompt is what Claude Haiku 5.5 runs with on claude.ai and the Claude apps, and it is published in the release notes. For safety evaluations and deployment decisions, the system card is the document to read.